**Why a tab may be missing from the Claude for Government tenant admin portal**

A tenant administrator may notice that a tab they expected is absent from the navigation of the Claude for Government tenant admin portal. Some tabs are displayed only if the tenant has them available. The Billing tab, which shows billing account balances and sets spend caps, is one of those.